To see only what one person wrote in Slack, a query can name that person in two ways. With a Slack username, the form is `from:username`; with a user ID, it is `from:<@U123456>`, where `U123456` stands in for the real ID. To look at the receiving side, `to:me` picks out messages sent directly to you. These three modifiers make up the user filters in the slack-search skill, found in the Slack plugin of anthropics/knowledge-work-plugins.